**Q: What kinds of tools were async tools on the Claude Messages API designed for? I'd like a rule of thumb before I go through our tool list.**

Look at how long each one runs. Async tools are intended for custom tools that take minutes. Typical candidates are a test run, a build, or a job on another system. With these, your application answers the call immediately with a `tool_result` whose `status` is `"running"` and sends the real result once it's ready. Claude can use those minutes to call your other tools or talk to the user.

Leave tools that return in seconds as they are. An ordinary result is simpler for them, since sending a result later usually costs another request and a response.